**Our CLM is connected over MCP. What does the legal plugin's contract review add in that case?**

With a Contract Lifecycle Management (CLM) system connected via MCP, the /review-contract skill in Anthropic's Legal Productivity Plugin gives Claude three extra jobs in Step 8, CLM Routing. First, Claude is told to recommend the appropriate approval workflow, judged by the type of contract and its risk level. Second, it is told to suggest the correct routing path, with standard approval, senior counsel and outside counsel given as examples. Third, it is told to note any approvals that are required because of the contract's value or the risk flags. All three are worded as recommending, suggesting and noting. Without a connected CLM, the skill skips the step.